**Q: I clicked "always allow" on several tool prompts while testing a scheduled task in Claude Code Desktop. One of those was a mistake. Is it permanent?**

It isn't. Those choices are saved as tool approvals for that task, and you can take them back. Open the **Code** tab, click **Scheduled** in the sidebar (**Routines** if your app has the earlier name), and click the task to open its detail page. The **Always allowed** panel there lists the tool approvals saved for this task, and you can revoke the one you didn't mean to grant. The same panel is the place to look whenever you want to check what a task has been approved to use.